A forecasting tool whose name, description and arguments never use the word "weather" can be missed when a search looks for that word. Working common keywords into tool descriptions improves discoverability in the Claude API. The advice follows from how supported models, `claude-haiku-4-5-20251001` and `claude-opus-4-7` among them, query a catalog of deferred tools: Claude writes loose patterns such as `".*weather.*"` instead of exact matches. This behavior belongs to the regex variant of the tool search tool, named `tool_search_tool_regex`.